**Block types for pre-call remarks and between-call reasoning**

`text` and `thinking` are the two Claude API block types that can hold a remark Claude makes before a tool call. The remark is a `text` block or, on some models, a progress update inside a `thinking` block. Reasoning between tool calls always appears in thinking blocks on these models:

- Claude Opus 5.6, 5.5, 5, 4.8, and 4.7
- Claude Sonnet 5.6 and 5.5
- Claude Fable 5.2, 5.1, and 5
- Claude Mythos 5.2, 5.1, 5, and Claude Mythos Preview